A bakery owner's nephew is building her a landing page and wants three product cards side by side on a laptop but stacked on a phone. Anthropic's article "Build responsive web layouts" (October 10, 2025) showed code Claude.ai generated for a product landing page with that layout. The code was mobile-first: the base style was one column, and media queries (CSS rules that apply above a given width) added columns on wider screens. An excerpt of its key rules:

```html
<meta name="viewport" content="width=device-width, initial-scale=1.0">
```

```css
.header { position: fixed; top: 0; width: 100%; z-index: 100; }
.feature-grid { display: grid; grid-template-columns: 1fr; }

@media (min-width: 768px) {
  .feature-grid { grid-template-columns: repeat(2, 1fr); }
}
@media (min-width: 1024px) {
  .feature-grid { grid-template-columns: repeat(3, 1fr); }
}
```

The header stayed fixed at the top. The grid showed two columns from 768px (tablet and up) and three from 1024px (desktop).